An executive assistant wants Claude to send replies, move meetings and tidy folders instead of only reading them. His Entra administrator asks what she would be approving. These actions are the write tools of the Microsoft 365 connector for Claude, which is read-only by default. They need consent to an updated permission set and must be enabled for the organization. The set includes:

- Mail.Send: send and forward email
- Mail.ReadWrite: create, update and delete drafts; move and label messages
- Calendars.ReadWrite: create, update, delete and respond to events
- Files.ReadWrite.All: create, update and delete OneDrive and SharePoint files and folders, with deleted items going to the recycle bin
- MailboxSettings.ReadWrite: manage categories, inbox rules and automatic replies
- ChatMessage.Send: send a Teams chat message
- ChannelMessage.Send: post or reply in a Teams channel
- Chat.Create: start a new chat